`source` is the object inside an `image` block that holds a picture from a Model Context Protocol (MCP) tool. It has `type: "base64"`, a `media_type` such as `image/png`, and the encoded `data`. With the MCP connector (beta, `mcp-client-2026-11-21`), these blocks sit in the `content` array of an `mcp_tool_result` block in the Claude Messages API response. Locate that block by `type`, since `mcp_tool_listing` blocks, which record a server's tools, can come first.

```json
{
  "type": "image",
  "source": {
    "type": "base64",
    "media_type": "image/png",
    "data": "iVBORw0KGgoAAAANSUhEUgAA..."
  }
}
```